A data analyst, Sunniva, has written Claude Code guidance for cleaning survey exports, and she now has background notes, a sample file and a small shell script with nowhere tidy to put them. The example-skill template in Anthropic's claude-plugins-official repository shows that a plugin skill's directory can hold optional supporting files beside SKILL.md, the required main definition:

```
skills/
└── skill-name/
    ├── SKILL.md          # Main skill definition
    ├── README.md         # Additional documentation
    ├── references/       # Reference materials
    │   └── patterns.md
    ├── examples/         # Example files
    │   └── sample.md
    └── scripts/          # Helper scripts
        └── helper.sh
```

Following this layout, Sunniva's background notes belong in `references/`, her sample file in `examples/` and her shell script in `scripts/`. Any extra documentation about the skill goes in README.md. None of these four additions is required; she includes only the ones she has material for.